Two engineers on a comic-book translation app disagree. One says that every part of the Claude API must handle storage the same way, since it is all one API. The other has noticed that the documentation treats features differently and wants to know the logic behind it.

The second engineer is right: different Claude APIs and features have different storage needs. The dividing question is whether the feature must store customer prompts or responses in order to work.

- If it does not require that storage, it might be eligible for zero data retention (ZDR). Eligibility is possible, not guaranteed.
- If it necessarily requires storage, Anthropic designs it for the smallest possible retention footprint.

To settle any single case, the engineers look the feature up in the feature eligibility table, which lists the API features that each data handling arrangement covers.